**How background sessions continue a carried workflow**

Background sessions in Claude Code once ran a carried workflow straight from the handoff file. Claude Code 2.1.300 (October 14, 2026) ended that practice. When such a session picks the workflow back up, the resumption passes through an approval instead, and the approval in question is the one belonging to the Workflow tool.